**Q: What prompt size is long enough to cache regardless of which Claude model a customer picks in our settings menu?**

A: Aim for 4,096 tokens, the highest minimum cacheable prompt length on Claude Platform. That figure applies to Claude Haiku 4.5, Claude Opus 4.6 and Claude Opus 4.5. The middle tiers are lower:

| Minimum | Models |
| --- | --- |
| 2,048 tokens | Claude Opus 4.7, Claude Mythos Preview |
| 1,024 tokens | Claude Opus 4.8, Claude Opus 4.1, Claude Sonnet 5, Claude Sonnet 4.6 |

If your menu omits the three 4,096-token models, the largest minimum among the remaining choices sets your target. A menu of Claude Opus 4.7 and Claude Opus 4.8, for instance, needs 2,048 tokens.